**Can I bump up the disk space for Claude Science on Windows for one big project and then set it back afterward?**

You can choose the size, but you can't reduce it later. Claude Science runs code on a Windows PC in a virtual machine by default, and with Claude desktop app version 19.39161 or later you can choose a **Disk size** for it of up to 100 GB. The disk can't be shrunk afterward, so pick a size that you can keep.

To set it, open a chat that uses your PC in the desktop app, select the computer icon (**Compute**) at the top right, and select your PC under **Remote compute**. Choose the **Disk size** there, alongside **Memory limit** and **Processor limit**, then restart the app.